When a turn is refused in Managed Agents, the Claude SDK's fallback middleware isn't there to retry it on another model, so the developer deals with the refusal separately. The retry from inside the SDK exists for Messages API requests and nowhere else. That limit applies to client-side fallback, the beta feature that passes refused requests down a list of models chosen by the developer.